"File only" and "Environment only" are labels that restrict where a self-hosted Claude Managed Agents server setting is supplied. A "File only" setting has no environment variable. An "Environment only" setting must stay out of the YAML settings file, or the server doesn't start. A third kind of label, such as "`bedrock` only", ties a setting to one provider, store, or secret manager, and setting it while a different one is in use also blocks startup.